**Sending a waiting Claude Code request once a usage limit lifts early**

A request held for a usage limit reset under `CLAUDE_CODE_RETRY_WATCHDOG`, Claude Code's retry switch for unattended sessions, can go out immediately when a periodic check finds the limit gone. This covers session and weekly limits on a claude.ai subscription. Checking stops while usage credits are in use or `CLAUDE_CODE_DISABLE_NONESSENTIAL_TRAFFIC` is set. The shortest gap between checks comes from `CLAUDE_CODE_RETRY_WATCHDOG_USAGE_LIMIT_RECHECK_MS`, a plain-digit whole number of milliseconds between `60000` and `10800000`. A missing or out-of-range value disables checking. Claude Code v2.1.305 is the minimum version.

```bash
export CLAUDE_CODE_RETRY_WATCHDOG=1
export CLAUDE_CODE_RETRY_WATCHDOG_USAGE_LIMIT_RECHECK_MS="60000"
```